If Anthropic can't read a Claude Enterprise organization's settings, an uploaded file can be refused even though the organization has set Inference hooks to observe its AI security server's verdicts without enforcing them. That case is one example of the few refusals that remain when the beta **Check files** switch is on. They are the exception to shadow mode, which otherwise lets a request continue to the model whether the server denies it or is unreachable.